On a fifteen-minute break, a call-center agent named Luis sees Claude offer a link for writing down how to get through bad moments. He expects a long form, a sign-up screen, and maybe a fee, so he almost skips it.

The link leads to a safety plan tool from Koko, a nonprofit that builds free, anonymous mental health tools and is not part of Anthropic. A safety plan is a short personal guide for moments when thoughts of suicide or self-harm come up. Making one takes about five minutes. The tool guides him one step at a time, and he decides what goes in. It is free and anonymous with no account needed, though carrier data usage may apply. In a crisis, Luis should contact a helpline at claude.findahelpline.com instead, or emergency services if in immediate danger.